An Owner at a landscaping company generates a credential for the MCP tunnel behind a crew-dispatch assistant in Claude Enterprise. She plans to close the window, tidy up the old entry, and look the value up tomorrow for the engineer.

Both parts of that plan would fail. A new connect token is displayed a single time, so she needs to put it into the team's secrets manager right away and hand it to the engineer that way. The old token must stay active too, because an install of the tunnel stack disconnects when its token is revoked.

The engineer then has two jobs. He writes down when the new token expires, since the tunnel client disconnects soon after expiry. After that, he switches every install that still uses the old token. Revocation waits until that work is finished.